The Corporate Development reference, `corp-dev.md`, is one of the reference files of the tear-sheet skill in the S&P Global plugin, which is kept in Anthropic's `anthropics/financial-services` GitHub repository. It defines a target evaluation profile written for an internal corporate development (Corp Dev) team that is assessing a potential acquisition. By default the profile runs 1-2 pages. The reference explains that length by noting that Corp Dev teams are comfortable with denser profiles and won't penalize a second page if the content is substantive.